A developer who already knows the Claude API ID for Claude Opus 5.6 has nothing new to memorize for Google Cloud. The string `claude-opus-5-6` carries over with no prefix or suffix, whichever company manages the offering. This holds for Claude Models on Google Cloud (Google managed) and equally for Claude Models on Google Cloud (Anthropic managed). As on any cloud platform, the data retention requirements specific to this model come first on the checklist.